**We already have External Storage registered with Anthropic and want to bring it under Terraform with an import. Does importing activate it the same way creating does?**

It does not. With the Anthropic Terraform provider, activation is tied to creation: when Terraform creates an `anthropic_beta_external_storage` resource, it activates the storage in the same step, and that is when Anthropic checks the bucket. Storage that Terraform imports into that resource is left as it is, without activation. External Storage here means a bucket in your organization's own cloud account that Anthropic writes inference data to. Don't count on an import to perform the activation that a create would have done.